**Q: I just came across something called Enterprise Search in the Claude plugin marketplace. What is it for?**

Enterprise Search is a plugin for searching across all of your company's tools in one place. Its listing on claude.com says you can use it to find anything across email, chat, documents and wikis without switching between apps. If you can't remember whether something was said in a chat thread, sent in an email or written on a wiki page, you ask once instead of opening each tool in turn. The plugin has two commands: `/search` queries all connected sources at once, and `/digest` produces daily or weekly activity summaries.